"How does the agent know where to look when a question is about renewals rather than support tickets?" An analytics lead at a subscription business asks this while organizing his team's warehouse notes for Claude.

The skill template in Anthropic's June 3, 2026 article "How Anthropic enables self-service data analytics with Claude" handles this with a section called Knowledge Base Navigation. It has one entry per business domain, a few dozen in total, and each entry points to a reference file following the pattern `references/[domain].md`. An entry can also state the kinds of questions the domain is used for, its key tables and a dashboards catalog. The first entry, with bracketed placeholders to fill in, reads:

```markdown
### [Domain A] → `references/[domain_a].md`
- **Use for**: [kinds of questions]
- **Key tables**: [...]
- **Dashboards**: `references/[domain_a]_dashboards.json`
```

He would write one entry for renewals and another for support.